A comic-book shop chain wants one-line blurbs for a million back issues at the lowest possible price. The developer considers pasting the entire inventory file, well over 100,000 tokens, into every prompt for context.

The Batch API, which processes requests asynchronously at a 50 percent discount, has its lowest listed rate on Claude Haiku 5.5: $0.05 input and $0.25 output per million tokens, for prompts up to 100,000 tokens. Claude Haiku 5.5 is priced by prompt length, and prompts over 100,000 tokens pay $0.25 and $1.25. Including the full inventory would multiply both rates by five, so sending only the relevant record keeps each request at the lower price.

Claude Haiku 4.5 is listed at one batch rate, $0.50 input and $2.50 output, which is higher than either Claude Haiku 5.5 tier.